If a workload must run under zero data retention (ZDR) or must use HIPAA-eligible features, one cost-saving option on Claude Platform is ruled out from the start. Submitting Messages requests in bulk for asynchronous handling cuts costs by 50 percent, but it meets neither requirement. Either requirement alone is enough to exclude it. The option in question is batch processing through the Message Batches API, whose `/v1/messages/batches` endpoint is not eligible for ZDR and not eligible for HIPAA.